Learning the principles behind a responsive layout, instead of only copying a pattern, can start with a question about why one method was chosen over another. An example is "Why use flexbox with flex-wrap instead of CSS Grid for this navigation?" The reply is meant to weigh the two methods on browser support, on layout flexibility, and on the use cases that each one fits. Anthropic's October 10, 2025 article "Build responsive web layouts" suggests putting this question to Claude.ai, the browser-based interface, and describes such explanations as a use that goes beyond code generation.